# Decision guide: edit the request, or contact Anthropic?

Some failures of the Claude API's Create Workspace endpoint (`POST /v1/organizations/workspaces`) are cleared by changing the request, and others need someone at Anthropic. The five codes here are all HTTP 400 and concern `inference_data_privacy`, the field (enabled by `efs-2026-10-01` in the `anthropic-beta` header) that controls Anthropic's human review and where retained data goes. External Storage means a customer's own storage.

**Contact Anthropic support** for `approval_required`. You asked to turn human review off, and your organization lacks Anthropic's approval to do that.

**Contact your Anthropic account team** for `storage_capacity_reached`. Anthropic has no room for this External Storage at the moment. The two contacts differ: support handles the approval, and the account team handles capacity.

**Change the storage value** for `external_storage_not_available`. The Workspace has no External Storage option and accepts only `internal`. The error's `message` explains why.

**Change the identifier** for `invalid_storage_arn`, which occurs on Claude Platform on AWS. You sent either something that is neither a bucket ARN nor an `estrg_` ID, or the `estrg_` ID of AWS storage. Supply the bucket ARN, `arn:<partition>:s3:::<bucket_name>`, which is also what responses give as that storage's `id`.

**Pick one of two edits** for `human_review_on_with_external_storage`. The Workspace would have had `safeguards_storage` on External Storage with `human_review` enabled, a pairing that fails because Anthropic offers no human review of data in a customer's own storage.
- Set `safeguards_storage` to `internal` to keep human review on.
- Set `human_review` to `disabled` to keep External Storage. This path depends on Anthropic's approval for the organization.